Sprinto is a plugin listed in the Claude marketplace at claude.com/marketplace/plugins/sprinto-mcp-plugins. According to its listing, it helps authorized organization users inspect compliance status, search policies and evidence, and answer security questionnaires. The listing also says it helps those users manage audits, controls, risks, vendors, people, policies, tasks, evidence "and much more." Anthropic does not control which tools the developer makes available.